**`InputResponseRequestParams` fields in `prompts/get`**

`InputResponseRequestParams` is the type from which `GetPromptRequestParams` inherits three fields in Model Context Protocol (MCP) version 2026-07-28: the required `_meta`, the optional `inputResponses` and the optional `requestState`. Because of this inheritance, a `prompts/get` request can carry a `requestState` string and an `InputResponses` map. That map holds the client's responses to server-initiated requests, and its keys correspond to the keys in the server's `InputRequests` map.

```ts
// Inherited by GetPromptRequestParams
_meta: RequestMetaObject;
inputResponses?: InputResponses;
requestState?: string;
```